A team may already have a Compliance Access Key and wonder whether it can pull Security posture results from Claude Platform's Compliance API. First, the organization named in the request path has to be one that the key covers. Second, the key needs a scope that grants this read. If the organization is covered, the team can look at the key's scopes: finding either `read:compliance_org_data` or `read:org_audit` there satisfies the scope requirement.